`query_cache` is a dictionary on the Python `VectorDB` class in the Claude Cookbook's Contextual Retrieval guide (September 2024). It maps each query string to that query's embedding, which speeds up repeated searches during evaluation. The `save_db` method converts the cache to JSON and pickles it together with the embeddings and metadata.

```python
data = {
    "embeddings": self.embeddings,
    "metadata": self.metadata,
    "query_cache": json.dumps(self.query_cache),
}
os.makedirs(os.path.dirname(self.db_path), exist_ok=True)
with open(self.db_path, "wb") as file:
    pickle.dump(data, file)
```